**Regulation and real-time risk in financial AI agents**

Anthropic's article "Building AI agents for financial services," published October 30, 2025, describes AI agents as autonomous systems that handle long-running, context-heavy tasks with minimal, if any, human intervention. Two of the challenges it identifies for banks and other financial institutions are overlapping regulation and the immediacy of financial decisions.

Regulation overlaps because one transaction might trigger compliance requirements from several bodies at once. The article names the SEC, the FDIC, state banking authorities, and, for cross-border payments, international bodies. Knowing which action to take is therefore not enough. An agent also has to understand which regulatory frameworks govern each decision and how to document its actions for different audit requirements.

Among the regulatory considerations that the article says belong in the agent's architecture are these three:

- SOC 2 and PCI DSS compliance for AI data processing workflows
- evidence-based validation that risk assessments are accurate
- documentation requirements for audit trails of AI decisions

Observability and traceability, the ability to see what an agent is doing and to follow how it got there, should be built in from day one, according to the article. Teams will want them simply for troubleshooting, and they will definitely need them for regulatory reasons.

The second challenge concerns timing. In other industries, the article observes, decisions can be reviewed later. Financial agents often make choices with an immediate effect on customer accounts, market positions, or regulatory standing. The article concludes that this demands fail-safe architectures, in which agents can act quickly but always stay inside predefined risk parameters that protect both the customers and the institution.